**The Logs page in the Claude Console (Claude Platform on AWS)**

**Logs** is a Claude Console page that lists per-request metadata for Claude Platform on AWS, and it requires the Admin role. The metadata includes fields such as time, model, workspace, token counts, and status. Prompts and responses are not part of the log entries, so the page describes a request without showing its text.